Setup notes written before June 30, 2026 may tell you to pick a dedicated settings scope when creating a Compliance Access Key for Anthropic's Compliance API. That option can no longer be selected or granted. Reading a linked organization's effective settings at `GET /v1/compliance/organizations/{org_uuid}/settings` now takes `read:compliance_org_data`, so create a new key with it. Any older key that holds only the former scope gets 403 Forbidden from the endpoint. The retired scope's name is `read:compliance_org_settings`.